For at least 3 days after Anthropic's maintenance role deletes an object, the old version remains in a customer-owned Amazon S3 bucket used with the Enterprise Frontier Safeguards (EFS) beta. Permanent removal is the job of the lifecycle rules, which clear the old version first. They then clean up the only thing the role's delete wrote to the versioned bucket, which is the delete marker.